A car-repair chat app lets mechanics attach manuals as the conversation goes on. One mechanic attaches two manuals in the first message and a third one later. When the answer relies on the third manual, the app links to the wrong file, because the developer restarts the count with each new message.

The Claude API's citations feature identifies the cited document with `document_index`. That number starts at 0 and counts through every document content block in the request, across all messages. The first two manuals are therefore 0 and 1, and the later one is 2. To resolve it, flatten the request's documents into one list. This Python assumes `messages` is the list sent in the request, each `content` is a list of blocks, and `citation` is a dictionary:

```python
documents = [
    block
    for message in messages
    for block in message["content"]
    if block["type"] == "document"
]
cited_document = documents[citation["document_index"]]
```